A music teacher's lesson site runs on the Zoom Video SDK for Web, and Tomás, who maintains it, wants students to turn their camera on and off and to flip from a face camera to one aimed at the piano keys.

The Stream object, obtained from `client.getMediaStream()` after joining, covers this. `startVideo(options?)` starts the camera and `stopVideo()` stops it; both return `ExecutedResult`. To build a picker, `getCameraList()` returns `MediaDevice[]`, and `getActiveCamera()` returns the ID of the camera in use as a string, so the picker can mark the current choice. `switchCamera(cameraId)` changes to another camera.

```typescript
await stream.startVideo();
const cameras = stream.getCameraList();
const currentId = stream.getActiveCamera();
await stream.switchCamera(cameraId);
await stream.stopVideo();
```